While setting up a new sell-side engagement, an M&A lawyer reaches the intake question about confidentiality level, picks something above standard, and asks where the explanation for that choice is kept. The corporate-legal plugin in Anthropic's claude-for-legal repository offers three levels: standard, heightened and clean-team. Its matter-workspace skill records the level in `matter.md`, the file describing the matter.

The last section of that template, "Notes on confidentiality", holds the detail for heightened or clean-team matters. It describes why the level applies and who may see the matter files. It also states whether cross-matter context is permissible even if globally on. Cross-matter context is the flag in the practice-level CLAUDE.md that, when `on`, lets a skill read across matter folders at the user's explicit request, so this section records the position for that one matter.